Formatting each newly written file with Prettier, Black or gofmt, recording file modifications in an audit trail, running linters after code changes and sending a notification when an operation finishes are all tasks that follow a tool call. In Claude Code, Anthropic suggests handling them with a script that starts right after a tool succeeds and is given details of the result, tool output included. The hook event for that moment is PostToolUse.